Priya writes backend code for a logistics startup and spends most of her day with Claude Code open in a terminal. Her tickets, design docs and pull requests live in Atlassian tools, and she wants her coding agent to see that context too. The Claude marketplace has a plugin for this, listed as `atlassian-twg-cli` and named Atlassian Teamwork Graph CLI. Atlassian describes it as its "agent-first interface to your entire work context" and says it is purpose-built for coding agents like Claude Code, whether run in the terminal or the desktop app. Priya's setup matches that target, so she installs the plugin and runs `/twg-setup` to connect her Atlassian account. If she used Claude Code in the browser, the listing would direct her to the Atlassian Rovo MCP plugin instead.